**Porting a `pypdf` step to another language**

*Our prototype pulls contract text with `pypdf` before sending it to Claude. Production is TypeScript, plus an older C# service and some PHP. What replaces it?*

Anthropic's legal summarization example pairs each language with a PDF text extraction library. Yours are `pdf-parse`, `PdfPig` and `smalot/pdfparser`. The full list:

| Language | Library |
| --- | --- |
| Python | `pypdf` |
| TypeScript | `pdf-parse` |
| C# | `PdfPig` |
| PHP | `smalot/pdfparser` |
| Java | `org.apache.pdfbox:pdfbox` |
| Go | `github.com/ledongthuc/pdf` |
| Ruby | `pdf-reader` |
| Rust | `pdf-extract` |

Whichever you use, the library turns the PDF's contents into text. Carry over the cleanup that follows as well: remove page numbers and extra whitespace before Claude summarizes the text.